A failed step in a multi-step protocol workflow leaves the user with two choices: run it again, or stop with the work saved. The prompt "Retry step? (Yes/No)" presents that choice, after Claude has shown the error message produced by the failing step's subskill (its instruction file). On No, the current state is saved and the orchestrator that sequences the steps exits. On Yes, the same step is run again. This is the step-failure rule of the clinical-trial-protocol skill in Anthropic's anthropics/healthcare repository on GitHub.